One error handler serves two jobs at a film production company: publishing a brand-new call-sheet plugin and updating an existing one. When files are saved but their skills are not yet usable, the handler must choose what to send next.

That state is `registration_pending` in Claude Platform's Plugins API, and the next request depends on which endpoint returned it.

**Create a plugin:** the plugin was created. Sending the create again returns `409 plugin_name_taken`, so upload the files as a version of `details.plugin_id` instead.

**Create a version:** the version was stored as `details.plugin_version_id`. Send the same request again, and if the response has a `retry-after` header, wait that long first.

Either way the upload reruns the registration of skills with claude.ai and stores one more identical version, normally served at once, so members can lose the plugin through content scanning.